**Three tool calls, one results message, then the reminder**

Suppose the model requests three tools in one turn and the application, running them itself through the Claude Messages API, wants a reminder visible at every step. The three `tool_result` blocks go into a single user message, and a fresh copy of the reminder is appended after it, round after round. Placing the reminder between two separate result messages puts a `user` message right behind it, which is a 400 error. The repetition is needed because each results message clears the previous turn-scoped system message (`clear_at: "next_user_message"`, beta header `mid-conversation-system-clear-at-2026-08-21`).